One shared library serves every deployment of a restaurant menu-costing agent, which keeps track of supplier prices from one run to the next. The author is writing a function that picks the right request header for whichever cloud a restaurant group uses, and wonders how many branches it needs.

Two are enough. The price notes live in memory stores, the beta feature of Claude Managed Agents that persists information across sessions, and four platforms support them. Amazon Bedrock is the only one where memory store requests carry the `managed-agents-2026-04-01` beta header; `agent-memory-2026-07-22` should not be sent there. The Claude API, Claude Platform on AWS, and Claude Models on Google Cloud (Anthropic managed) all use `agent-memory-2026-07-22` on memory store calls.

Sending both values everywhere is not a shortcut. On those three platforms, the combination returns a 400 error on a memory store call.